A game artist with a folder of mismatched animation clips wants them on his desk gadget. He would like a finished example to copy and a script to fix the sizes, without reading firmware. The gadget runs the example desk pet from Anthropic's claude-desktop-buddy repository.

Both things sit outside `src/`. The `characters/` folder holds example GIF character packs, each a folder with `manifest.json` and 96px-wide GIFs, and `characters/bufo/` is a working one. The `tools/` folder holds generators and converters.

Two scripts in `tools/` suit his task. `tools/prep_character.py` takes source GIFs at any sizes and produces a 96px-wide set with the character at the same scale in every state. `tools/flash_character.py` skips the Bluetooth round-trip by staging a pack into `data/` and running `pio run -t uploadfs` over USB:

```bash
tools/flash_character.py characters/bufo
```

The whole pack folder must fit under 1.8MB.